The technical cofounder of a small startup is drawing up a shortlist of AI code review tools that her developers could use from Claude Code. For each one she wants a figure showing how many times it has been installed, taken from a public page that she can cite to her partner.

For Greptile, the AI-powered code review agent that integrates with GitHub and GitLab, that page is its plugin listing on the claude.com marketplace, at https://claude.com/marketplace/plugins/greptile. The listing showed 56,611 installs. The count appears under the label "Installs", near the top of the listing, alongside a "View source" link for the plugin's source. In her shortlist she records 56,611 as the number that the Greptile listing showed when it was read, and she notes it as a count of plugin installs.